Annotations in the view-pdf skill of Anthropic's pdf-viewer plugin all need three properties:

```
id    unique string
type
page  1-indexed
```

Positions are given in PDF points, where one point is 1/72 inch. The origin is the top-left corner of the page, and Y increases downward. A US Letter page measures 612×792 points in this system.